**How do I get a list of the Slack channels Claude Tag is configured for in one of our workspaces?**

Use the List Slack Channels endpoint of the Claude API's beta Claude Tag organization API:

```
GET /v1/organizations/claude_tag/slack_channels
```

Each call covers a single Slack workspace, which you name with the `slack_workspace_id` query parameter. The response lists that workspace's set-up channels, ordered by `created_at` with the most recently created first. To cover several workspaces, send one request per workspace. The endpoint is in beta, and the example request for it sends the header `anthropic-beta: experimental-claude-tag-2026-10-21`.